Claude Platform on AWS has a designated API for usage and cost reporting: the Usage and Cost Analytics API, which is in beta. Users of Claude Platform on AWS should call it instead of the Usage and Cost API, the legacy API that consists of `/v1/organizations/usage_report/messages` and `/v1/organizations/cost_report`.